**If a session is stopped on `requires_action` for ten minutes, will `EnvironmentWorker` time out on it?**

No. Idle time with a `requires_action` stop reason isn't counted toward the limit. In Claude Managed Agents (beta), the option `max_idle` (TypeScript: `maxIdleMs`; Go: `MaxIdle`) sets how long this self-hosted SDK worker waits on an otherwise idle session before finishing with it. The default is 60 seconds.

The values are written differently in each language:

| Goal | Python | TypeScript | Go |
| --- | --- | --- | --- |
| Wait 5 minutes | `300` | `300_000` | `anthropic.Ptr(5 * time.Minute)` |
| No limit | `None` | `0` | `new(time.Duration)` |

Watch the units when porting code, since five minutes is `300` in Python and `300_000` in TypeScript.